A reviewer on a crime-fiction research assistant flags a function that strips blocks from certain assistant turns before resending them. The team's rule is never to edit history, because preserved thinking on the Claude API verifies replayed `thinking` blocks against an unchanged conversation prefix.

The function is correct if it handles turns that hold a `fallback` block. For those turns, the Refusals and fallback page ("Continuing the conversation", which has the full list) asks the client to leave out these blocks where they come before the final `fallback` block:

- `thinking`
- `redacted_thinking`
- client-side `tool_use`
- unpaired `server_tool_use`

Two conditions keep this from being a prefix break. The omission starts the first time the turn is sent back, and the `fallback` block itself stays where it appeared. The reviewer should confirm both and then approve the code.